# Four mistaken assumptions about Claude's web search tool

**"All versions of the tool have the same data retention eligibility."** They differ. The web search tool is eligible for Zero Data Retention (ZDR), with restrictions for Covered Models. By default, however, `web_search_20260209` and later versions are not eligible for Legacy ZDR, EFS ZDR or HIPAA readiness. The reason is dynamic filtering, the feature in which Claude writes and runs code to filter search results before they reach the context window.

**"A newer version always filters."** Filtering is the default on `web_search_20260209` and later, and it can be switched off. The `allowed_callers` field controls whether Claude calls web search directly or from code execution:

```json
{
  "type": "web_search_20260318",
  "name": "web_search",
  "allowed_callers": ["direct"]
}
```

With this definition Claude calls web search directly and no dynamic filtering takes place. For models that do not support programmatic tool calling, the setting is required, and leaving it out produces a 400 error that says to set it.

**"Dynamic filtering needs the code execution tool in the request, at extra cost."** Neither part holds. On these versions `allowed_callers` defaults to `["code_execution_20260120"]`, and the API provisions the necessary code execution automatically. The calls made this way are not charged beyond standard token costs.

**"Web search is set up the same way in every Claude product."** A Messages API request has web search only when a `web_search` tool appears in `tools`, and settings such as `max_uses`, domain lists and `user_location` belong on that tool. Managed Agents has web search on by default in the agent toolset, and it comes without `max_uses`, `citations` or `cache_control`.